Beatriz administers a Claude apps gateway, Anthropic's self-hosted gateway, for a university software group. She plans to block Haiku 4.5 and wants to know which model Claude Code will use for side work like titling sessions.

Unless `ANTHROPIC_DEFAULT_HAIKU_MODEL` pins a model, Claude Code signed in to a Claude apps gateway chooses the model for background tasks in this order:

1. Haiku 4.5, if the gateway offers it and the `availableModels` and `deniedModels` settings allow it.
2. Otherwise, the newest Haiku that the gateway offers and those settings allow.
3. With no such Haiku, the main model.

From v2.1.295 through v2.1.353, Claude Code used Haiku 4.5 or else the main model. Once Beatriz blocks Haiku 4.5, clients on those versions fall back to the main model, while later clients pick another allowed Haiku if the gateway offers one.